# Comparison: Vanilla JS and Next.js Patterns for the Zoom Video SDK UI Toolkit

According to the `ui-toolkit/web` skill in the partner-built Zoom plugin for Claude, the Zoom Video SDK UI Toolkit is framework agnostic and runs with React, Vue, Angular, Next.js and vanilla JS. It ships with chat, screen share, settings and virtual backgrounds, and developers can pick features and customize themes. The skill's quick start shows two integrations that differ in how they load the library and manage the session.

The vanilla JS version uses static imports and passes a DOM element to `joinSession`, along with a `config` object of session settings:

```javascript
import uitoolkit from "@zoom/videosdk-zoom-ui-toolkit";
import "@zoom/videosdk-ui-toolkit/dist/videosdk-zoom-ui-toolkit.css";

const container = document.getElementById("sessionContainer");
uitoolkit.joinSession(container, config);
```

The Next.js/React version is a `'use client'` component that loads the package inside `useEffect`:

```typescript
const uitoolkitModule = await import('@zoom/videosdk-zoom-ui-toolkit');
const uitoolkit = uitoolkitModule.default;
uitoolkitRef.current = uitoolkit;

if (!isMounted || !containerRef.current) return;

uitoolkit.joinSession(containerRef.current, config);
```

| Aspect | Vanilla JS | Next.js/React |
|---|---|---|
| Loading the library | Static `import` | Dynamic `import()` in `useEffect` |
| Holding the library | The `uitoolkit` binding | Default export stored in a ref |
| Container | Element from `document.getElementById` | `containerRef.current` |
| Check before joining | None shown | `isMounted` true and container present |
| Teardown | None shown | Cleanup sets `isMounted` to false and calls `closeSession(containerRef.current)` in a try/catch |

In both examples the stylesheet path starts with `@zoom/videosdk-ui-toolkit`, while the JavaScript comes from `@zoom/videosdk-zoom-ui-toolkit`.